**Q: One model in my `anthropic_models` output has an epoch timestamp in `created_at`, and lots have a null `deprecated_at`. I assume that's expected behaviour and not a bug?**

Both are expected. In the Anthropic Terraform provider's `anthropic_models` data source, `created_at` is an RFC 3339 datetime string for the time the model was released, and it may be set to an epoch value when the release date is unknown. An epoch value there may therefore be a stand-in for a missing date.

`deprecated_at` is also an RFC 3339 datetime string, and it records the model's most recent deprecation. It is populated for models whose lifecycle stage is `deprecated` or `retired`. While a model is `active`, the attribute is `null`.